Running Claude Cowork in the cloud lets a user hand off a task from their phone. The capability is in beta and is available only on eligible plans. The Claude Academy course "Introduction to Claude Cowork" describes a typical moment for it: something comes to mind off-hours, and the user delegates it from the phone at that point.